**Console vs. managed settings: which one wins for region and model list in Claude Code?**

The Enterprise Admin Console wins for those values. While a developer is signed in to your console-managed organization, your connection (what you configure on the console's **Connection** page) replaces a specific set of `env` values in the computer's managed settings: the cloud provider, the region, the project, the resource, the provider base URL, and custom request headers.

Models follow a similar rule with one condition. If the console has a **Model list**, that list replaces `availableModels` from the computer. Not everything in `env` is replaced, though. Proxy variables set there on the computer persist.